The Message Batches API supports up to 300k output tokens when the beta header `output-300k-2026-03-24` is used with one of these models:

- Claude Opus 4.6, 4.7, 4.8, 5 and 5.5
- Claude Sonnet 4.6, 5 and 5.5
- Claude Haiku 5.5

Claude Opus 5.6, Claude Sonnet 5.6 and Claude Fable 5.2 do not appear among the supported models. The feature is in beta and is described for batches, not for the synchronous Messages API.